**A pairing conversation about a silent preview pane (Claude Managed Agents, beta)**

Two engineers were looking at a chat window that stayed blank while an agent worked. The window was meant to show event deltas, the opt-in `event_start` and `event_delta` events that preview an agent's text while the model is still generating it.

**Priya:** The finished `agent.message` events arrive, but I never see a delta. Tomas already enabled previews for this session from his dashboard.

**Lena:** His setting does nothing for you. `event_deltas[]` belongs to one stream connection, and the session has no such switch. If your connection left the parameter off, it gets the buffered events and no `event_start` or `event_delta`.

**Priya:** I added it and reconnected halfway through a reply. That reply still showed no preview.

**Lena:** You joined too late. The opted-in connection has to be open before the model request begins. One opened afterward receives no deltas for the event in flight, and you can't ask for the missed ones again.

**Priya:** This time I connected first. The pane sat empty while the agent called an MCP tool.

**Lena:** That is expected. Previews carry assistant text only, so tool use, tool results and MCP results never show up as deltas.

**Priya:** And when a subagent does the writing?

**Lena:** A connection previews just the thread it reads. If the turn never touched that thread, an opted-in stream shows no previews. Call `GET /v1/sessions/{session_id}/threads` to list the session's threads, find the one that ran, and open that thread's stream with the parameter.